CISOs bring up two needs together, according to Anthropic's May 2026 article: putting AI into production safely and modernizing the cyber function. PwC's answer has two parts. Scaled Frontier Defense places Claude Opus-powered agentic reasoning inside existing vulnerability management, detection, security engineering, and GRC workflows, so execution can be autonomous within defined guardrails and auditability. Secure AI Adoption supplies deployment, governance, and audit evidence for the CISO and CRO, taking enterprises from sandbox to production in weeks rather than quarters. Both belong to PwC's Claude Native Cybersecurity offering.